**Design note: incremental conversation caching and usage checks (Claude Messages API, Python)**

This chat service caches its history with explicit breakpoints, which are `cache_control` markers placed on individual blocks. Each turn marks the system prompt block and the last content block of the last user message, whose `content` is sent as a list of blocks.

```python
import anthropic

client = anthropic.Anthropic()

response = client.messages.create(
    model="claude-opus-5-6",
    max_tokens=1024,
    system=[
        {
            "type": "text",
            "text": "...long system prompt",
            "cache_control": {"type": "ephemeral"},
        }
    ],
    messages=[
        {"role": "user", "content": "Hello, can you tell me more about the solar system?"},
        {"role": "assistant", "content": "Certainly! It consists of eight planets..."},
        {
            "role": "user",
            "content": [
                {
                    "type": "text",
                    "text": "Tell me more about Mars.",
                    "cache_control": {"type": "ephemeral"},
                }
            ],
        },
    ],
)
print(response.usage.model_dump_json())
```

Marking the newest user block on every turn lets the cached prefix grow with the conversation.

Before relying on this design, check two simpler setups, where the usage fields are easy to predict.

*System message only.* Mark just the last system block and send a first request. `cache_creation_input_tokens` should cover the entire system message, including any document placed in it. `cache_read_input_tokens` should be 0 because nothing was cached yet, and `input_tokens` should reflect the user message alone.

*Tools only.* Put `"cache_control": {"type": "ephemeral"}` on the last entry of the `tools` array. On the opening request, the tokens for all tool definitions are counted under `cache_creation_input_tokens`. Repeat the request before the entry expires and those tokens move to `cache_read_input_tokens`.